**What is a "breadth pass" in eval hill-climbing?**

Hill-climbing means repeatedly changing a Claude-powered app and rerunning a fixed eval to move its score. Normally the loop is serial, with one change per round. A breadth pass is a one-shot alternative. You list every dimension of the eval that the artifact you're tuning doesn't cover yet, draft minimal coverage for each of them in parallel, and then apply all the drafts at once in a single round.

The reason to do it is reach. When the remaining failures are spread over many small uncovered dimensions, one breadth pass covers more ground in a round than the serial loop would in ten. Each draft only needs to be minimal.